**Briefing: two signals that can change a promotion recommendation**

*Subject:* the content-strategy skill in Anthropic's Small Business plugin, which writes a sales brief recommending what a business should promote.

*Ground rule.* Every recommendation rests on the business's actual sales data. The skill does not allow category assumptions as a basis, and it expects the brief to cite particular products and particular figures. Two kinds of data can shift a recommendation away from what one-time sales totals alone would suggest.

*Signal one: stock, from Shopify.* The skill states that the inventory check "matters more than it looks" and tells Claude to cross-check stock before any product joins the push list, the set of products the brief says to promote. Its illustration is a product down to eleven units. Pushing that product, the skill argues, yields a campaign that sells out within two days and leaves everyone it reached disappointed.

*Signal two: recurring revenue, from Stripe.* Where a business has subscriptions or other recurring revenue, the skill draws those figures from Stripe. They are useful for catching a product with flat one-time sales and a growing recurring base. According to the skill, finding such a product changes what to promote and how to promote it.

*How the two differ.* The stock check can remove a product from the push list even when it sells well. The Stripe data can reveal growth in a product that looks flat, and it is relevant only to businesses that have recurring revenue.